**`Client::builder()` finds no cloud credentials (Claude API Rust SDK)**

`Client::builder()` on a cloud platform client in `anthropic::platforms` does not look for any credentials. For that reason it is not the recommended starting point in the Rust SDK. The platform's `Client::from_env()` and `ClientBuilder::from_env()` do the lookup, finding the default AWS or Google credentials. The builder form allows further settings, such as a region, before `build()`.

```rust
let client = anthropic::platforms::bedrock_mantle::ClientBuilder::from_env()
    .region("us-east-1")
    .build()?;
```